**Session transcripts in the Compliance API: local and remote**

Session transcripts available through Anthropic's Compliance API come in two kinds.

| Kind | Origin | Retention |
|---|---|---|
| Local | Users' machines, in apps such as Cowork and Claude Code | 6 years by default |
| Remote | Cowork in the cloud and Claude Tag | No default period |

A finite custom conversation retention period set in claude.ai replaces the 6-year default for local transcripts. Local sessions with ZDR (zero data retention) in effect are not captured, and under HIPAA readiness only Cowork and Claude Code local sessions are captured, with 30-day storage.